A photographer's captioning script suddenly fails on his laptop. He renamed a few things last week and also signed out of one account, so he isn't sure which change broke it.

The latest version of the `ant` CLI has set rules for unusable profiles, its stored sign-ins. They apply to API requests unless a key or token is piped to the command:

- If `--profile` names a profile that doesn't exist, the request fails.
- If `--profile` names a signed-out profile with no federation settings, the request fails.
- If `ANTHROPIC_PROFILE` names a missing profile, the request fails unless `ANTHROPIC_API_KEY` or `ANTHROPIC_AUTH_TOKEN` is set.

An exported key therefore rescues only the third case. He can compare names, then sign in, which creates the profile if it is missing:

```bash
ant profile list
ant auth login --profile captions
```